Every time the public library's reference bot needs one new instruction, such as "the local-history room is closed today," its developer pastes the entire original prompt in front of it, afraid that the update will wipe out the standing rules about catalog searches.

On Claude Managed Agents, the pasting is unnecessary. A `system.message` event appends. It joins the session's system context as a turn with `role: "system"`, while the top-level prompt from the agent definition's `system` field remains where it was. The event only needs the one new sentence about the closed room. For the same reason, it is not a way to swap out the original prompt, which is fixed for the session's lifetime.

Support depends on the agent's primary model. Claude Opus 4.8 and later, Claude Sonnet 5.5 and later and Claude Haiku 5.5 are among those that accept the event; with Claude Sonnet 5 it is rejected.